One helper method in a screenwriting app records each reply from Claude and the reason that generation ended. It was written for scene drafts, and now the compiler rejects it when a newer dialogue feature passes in its reply. The newer feature calls `client.beta().messages()`.

In the Claude API Java SDK, the response type and the stop-reason type each come in two versions, one per client path:

| Client path | Response | Stop reason | Package |
|---|---|---|---|
| `client.messages()` | `Message` | `StopReason` | `com.anthropic.models.messages` |
| `client.beta().messages()` | `BetaMessage` | `BetaStopReason` | `com.anthropic.models.beta.messages` |

The existing helper accepts `Message`, so it suits only the non-beta path. The developer adds a second method for the dialogue feature, using these imports:

```java
import com.anthropic.models.beta.messages.BetaMessage;
import com.anthropic.models.beta.messages.BetaStopReason;
```